# Handoff note: dividing the work between application and infrastructure teams

**Context.** Our Claude Managed Agents workload (beta, Claude API) is leaving its Anthropic-run cloud environment for a self-hosted sandbox, where the agent's bash and file tools run on our machines. This note assigns owners.

## Application team

- Leave the agent definition alone. No new agent is needed for this move.
- Create a `self_hosted` environment.
- Reference that environment's ID in new sessions and deployments.
- Keep using the current API key. Application credentials carry over, and the same is true for applications that use AWS credentials or Google Cloud credentials.
- Expect our skills and MCP servers to carry over as well.

## Infrastructure team

- Run the worker. This is the program that carries out tool calls and sends each result back, and we did not have one in the cloud environment.
- Generate the environment key in the Claude Console. The worker authenticates with it, and we own its storage and rotation.
- Act as operator of the worker hosts. That covers hardening the sandbox image, controlling network egress, and isolating sessions from each other.

## If this plan is reused on another platform

| Platform | Worker authentication | Worker code |
| --- | --- | --- |
| Claude Platform on AWS | Platform credentials, no environment key | See that platform's guide for what differs |
| Claude Models on Google Cloud (Anthropic managed) | Platform credentials, no environment key | Written by us; a prebuilt worker is not an option |

On either of those platforms, strike the key generation and key rotation tasks from the infrastructure list. The host security tasks remain. On Google Cloud, add the work of writing the worker.